When a workspace comes off a telemetry destination's "exclude" list, the destination resumes receiving its spans, provided the destination still exists. Coming off an "include" list has the opposite result, and the destination no longer gets that workspace's spans. A workspace can be dropped because the list was edited or because the destination itself was deleted. In either situation, the Compliance API endpoint `GET /v1/compliance/activities` reports the event as `platform_telemetry_destination_workspace_removed`.